**Q: Claude Code settings profiles have version numbers in the Compliance API feed. Does the group assignment list have a version number too?**

The assignment list is identified by version tags, which are strings, not by numbers. This list is the ranked mapping of user groups to Claude Code managed-settings profiles, plus an optional catch-all profile. When it is replaced, the Claude Compliance API records an `org_claude_code_managed_settings_assignments_updated` activity, available from `GET /v1/compliance/activities`.

Two fields on that record carry the tags. `previous_list_etag` is the list's version tag immediately before the change, and `current_list_etag` is its version tag immediately after the change. Both are optional strings that can be null, so a record may lack either one. The numeric `current_version` field belongs to profile activities such as `org_claude_code_managed_settings_profile_created`.